# Design note: retiring memory stores in the Claude API

**Context.** An application on the Claude API creates memory stores through the beta endpoint `POST /v1/memory_stores`. Each store is a named container for agent memories that Managed Agents sessions attach and mount as a directory. Some stores eventually stop being needed, and this note records what archiving does so that the retirement job is built correctly.

**Archiving is permanent.** It can't be undone. The store object shows its state in `archived_at`, which is `null` until the store is archived and an RFC 3339 time from then on.

**What changes afterwards.**

| Operation on an archived store | Possible? |
|---|---|
| Attach it to a new session | No |
| Update the store | No |
| Create or update a memory | No |
| Read a memory | Yes |
| Delete a memory | Yes |
| Redact memory versions | Yes |
| Delete the store | Yes |

**Consequences for the job.**

1. Final edits come first. Any last `metadata` label or `description` change must be written before archiving, because the store can't be updated later.
2. Inactivity can't be judged from `updated_at`. That field responds to changes in `name`, `description` or `metadata` and to archiving, and it ignores changes to memories. A store in heavy use can show an old timestamp.
3. Targets are chosen by `id`, the unique `memstore_...` value. Several stores in a workspace can share a `name`, so selecting by name could permanently archive the wrong one.
4. Cleanup can wait. Reading, deleting and redacting still work after archiving, so the contents can be reviewed before the store is deleted.